`Voice stream error: WebSocket upgrade rejected with HTTP <status>` means a server refused the Claude Code voice dictation connection with the status shown, so the cause isn't a network outage. A 400-range status usually comes from a stale sign-in, or from a proxy or bot-protection service replying in place of the transcription service. Refresh your sign-in with `/login`, and if the status persists, look for a VPN or proxy on your network path. When the rejection arrives while you're still recording, a status outside the 400 range is retried once before the message appears; a 400-range status isn't retried.